**Q: Can someone give me a shell command for pulling a user out of an RBAC group? We're on Claude Enterprise and I'd like to try it from the terminal before I script anything.**

This curl command calls the Claude API's Remove RBAC Group Member endpoint:

```bash
curl https://api.anthropic.com/v1/organizations/rbac_groups/$RBAC_GROUP_ID/members/$USER_ID \
    -X DELETE \
    -H 'anthropic-version: 2026-10-21' \
    -H "Authorization: Bearer $ANTHROPIC_API_KEY"
```

Set `RBAC_GROUP_ID` to the group's ID, `USER_ID` to the ID of the user to remove, and `ANTHROPIC_API_KEY` to your key, which travels as a bearer token in the `Authorization` header. The `anthropic-version` header is optional. Only Claude Enterprise organizations can use the endpoint, and it can't change groups provisioned by an identity provider (source type `"scim"`).